Aiko, a market analyst, finds herself signed out of Claude one afternoon, along with every colleague near her desk. Her company is on a Claude Enterprise plan, and IT announced that morning that it was disconnecting Claude from the corporate login system.

The sign-out is the expected result of deleting an organization's single sign-on (SSO) connection. When an administrator of a Claude Team, Enterprise or Claude Console organization confirms "Delete connection", everyone with an email address on the organization's verified domains is signed out. A verified domain is one the company has proven it owns, and Aiko's work address is on it.

To get back in, she signs in with an email login link. The deletion can't be undone, so administrators planning one can tell staff beforehand to expect the sign-out and the email link.